Priya, a project coordinator, noticed that one memory note was never saved in Claude Desktop on third-party (3P). Her administrator had recently turned on a security check for skills, and she didn't see what skills had to do with memory.

The two are linked through one setting. Skill scanning checks user-added skills and plugins for signs of malice, and administrators can turn it on by setting `skillScanningEnabled` to `true`. In Claude Desktop 20.12914.0 or later, while `skillScanningEnabled` is `true`, Claude also doesn't save a memory note that a model couldn't check.

When a note is missing, the administrator should look at two conditions: whether the app is on version 20.12914.0 or later, and whether `skillScanningEnabled` is `true`. If both hold, a note that a model couldn't check is one possible explanation for what Priya saw.